**When an SSH host doesn't have the exact versions Claude Desktop needs**

An SSH host missing the precise program versions could still serve Claude Desktop after the v19.39161.1 update of December 17, 2026, because Claude began accepting older copies from the administrator-filled folder. For the SSH helper, the oldest acceptable build was that of the December 15, 2026 release. For Claude Code, the allowance was ten versions back at most, with 2.1.347 as the floor. This third-party deployment change concerned the setting `sshHostProgramsPreinstalled`.